**I already run a shop on GoDaddy. My understanding is that the GoDaddy plugin for Claude isn't only for newcomers and can handle my current store too. Correct?**

That's right. The plugin's listing in the Claude marketplace addresses existing GoDaddy customers directly and names two things they can do: manage a storefront they already have, or set up new mailboxes. The tool list reflects both. Store tools include `create_store_product` and `adjust_store_inventory`, and the mailbox tools are `check_mailbox_eligibility` and `create_mailbox`.